# Environment Inspection: How a Claude Agent Learns What Its Actions Did

An AI agent built on Claude acts on the world through tools, but acting and knowing the result are separate things. Left to itself, Claude operates blindly. *Environment inspection* is the practice of letting Claude observe its surroundings so that it understands what its actions accomplished, and it is crucial for building effective agents.

## The problem, seen through computer use

Suppose Claude is working with computer tools and clicks a button. The interface changes in response. A new page might load, or a menu might open. Typing text changes the screen as well. Claude has no inherent knowledge of which change took place. Until it sees the result, it cannot judge whether the action succeeded, and it cannot plan its next move effectively.

Computer use tools close this gap by design: after each action, they automatically return a screenshot. That image shows Claude the new state of the environment and lets it gauge how far it has progressed toward finishing the task. In one example, Claude issues a call to type "Did you read @", and the screenshot that comes back shows "Did you re" in a browser text box. The screenshot is how Claude learns what is actually on the screen.

## The same idea for files

File operations follow this principle under the name *reading before writing*. To modify code, Claude first has to understand what the file currently contains, which means reading it before editing it. The step sounds obvious, yet it is critical, and many developers overlook it when they build agents.